SSH sessions let Claude Code run on a remote machine from Claude Desktop. To use one, add an SSH connection, start a session from the **Code** tab, and pick your remote machine. The target can be any machine that you can log in to with `ssh`, such as a dev box or a cloud VM. SSH sessions are best for code that lives on a remote machine and for tasks that can keep running after you close your laptop. Running the Claude Code CLI on the remote machine is the other option.